**I set up sign-up from my connector. Why don't users get a prompt?**

My server changes for signing in with Claude are finished. I expected people adding my connector to see something right away. Is it automatic?

**Answer:** It isn't. Sign-up from your connector, part of the beta for signing in with Claude, shows a dialog box in Claude that offers **Continue with Claude** to people who add your connector. For your listing, that dialog box starts off and remains off until you ask Anthropic to turn it on. Anthropic reviews the connector first and turns the dialog box on only after that review. Finishing your own setup doesn't make it appear for your users, so you still need to request the review.